Before planning agent identity, secret manager storage, or any other part of self-hosted Claude Managed Agents, find out whether one of your Claude Console organizations has been granted access. If one has, signing in to the Claude Console and switching to it is the step to take. If none has, the contact for requesting access is your Anthropic account team.